**Keeping a fixed return type while supporting MCP tasks**

A Model Context Protocol client whose `tools/call` method always returns `CallToolResult` can leave that contract as it is. When the server answers with a task to poll, the client can do the polling transparently and hand its caller only the completed result. Applications that can make use of the task lifecycle MAY be offered new surfaces that expose it directly. This is the guidance of SEP-2663 (created 2026-04-27), which defines the MCP Tasks extension; the current specification has the final word.